**Q: How do I sign a curl request for Managed Agents session events on Claude Platform on AWS? I know SigV4, I just need the service name and whether an Anthropic key is involved.**

The SigV4 service name is `aws-external-anthropic`, and the request carries AWS credentials in place of an Anthropic API key. Here is List Events from the Claude Managed Agents beta on Claude Platform on AWS:

```bash
curl https://aws-external-anthropic.$AWS_REGION.api.aws/v1/sessions/$SESSION_ID/events \
    -H 'anthropic-version: 2026-10-21' \
    -H 'anthropic-beta: managed-agents-2026-04-01' \
    --aws-sigv4 "aws:amz:$AWS_REGION:aws-external-anthropic" \
    --user "$AWS_ACCESS_KEY_ID:$AWS_SECRET_ACCESS_KEY" \
    -H "x-amz-security-token: $AWS_SESSION_TOKEN" \
    -H "anthropic-workspace-id: $ANTHROPIC_AWS_WORKSPACE_ID"
```

`--aws-sigv4` names the region and the service. `--user` supplies the access key ID and secret access key joined by a colon, and the session token travels in the `x-amz-security-token` header.